`environment_id` is the only path parameter of the Delete Environment endpoint in the beta Claude API. It is a string, and it tells the API which environment to delete. An environment ID looks like `env_011CZkZ9X2dpNyB7HsEFoRfW`, and it goes at the end of the URL path.

```
DELETE /v1/environments/env_011CZkZ9X2dpNyB7HsEFoRfW
```